EFS, short for Enterprise Frontier Safeguards, is available in beta on Amazon Bedrock, and AWS handles both onboarding steps for it. An organization obtains its access from AWS and then completes the setup with AWS as well. The Claude Console plays no part in either step on this platform, so Console instructions for EFS should not be applied to a Bedrock deployment.